Priya's electrical contracting business had crews on several sites this fortnight. She wants to see what each site cost her in labor, and her electricians already write down their hours per site.

This is job costing, covered in the Books Sync reference of the payroll-prep skill in Anthropic's small-business plugin. When a business tracks labor to jobs, the skill tells Claude to allocate wages expense by the job hours already captured on the timesheets.

The cost that gets allocated depends on one condition. If Priya has given a burden rate, the loading added on top of raw wages, Claude allocates at fully burdened cost. If she hasn't, Claude allocates raw wages and labels them as raw wages. The skill forbids inventing a burden rate to fill the gap, because a made-up figure would make every job margin wrong.